**Two quick ones: who confirms we have Legacy ZDR, and who handles deleting data from features it doesn't cover?**

Your Anthropic account representative can help with both.

Legacy ZDR is the legacy zero data retention arrangement for the Claude API. To confirm whether your organization has it, check your contract terms or ask the account representative.

Features that are not ZDR eligible, such as the Batch API, the Files API and code execution, retain data according to each feature's documented policy. To discuss deletion options for data held by those non-ZDR features, contact the same account representative.